**Q: How do I use the Stagehand plugin? Got sample prompts?**

You ask Claude to perform web tasks in plain language. The marketplace listing for Stagehand, the browser automation plugin for Claude Code, gives five examples:

- "Go to https://news.ycombinator.com and summarize the top 5 stories"
- "Open my app at localhost:3000 and test the login flow"
- "Extract all product prices from this e-commerce page"
- "Fill out the contact form on example.com with my details"
- "Take a screenshot of the homepage and check if the hero banner is visible"

Together these cover summarizing a public site, testing a locally running app, data extraction, form filling and a visual check by screenshot.